To have Claude and its subagents continue their work while tools are still running, and to let Claude answer the user's messages in the meantime, a developer using Claude Managed Agents enables one feature when creating the session. That feature is async tools, which Anthropic introduced on December 9, 2026 for Claude Opus 4.8 and newer models, while Claude Managed Agents was in public beta.